An in-house lawyer at a travel booking company is drafting a first reply to someone who wants their records. She isn't sure what to say about possible delays or about charging for the work.

Anthropic's privacy-legal plugin (in claude-for-legal) has a dsar-response skill whose acknowledgment template for a Data Subject Access Request addresses both points. On timing, it promises the requester that if more time is needed because the request is complex, or because other requests from them arrived at the same time, they will be told before the initial deadline and given the reason. Where the regime allows an extension, the letter cites the controlling provision.

On cost, the line is "No fee applies to this request." The alternative wording says a fee applies only if the regime permits it and the request is manifestly unfounded or excessive, and the provision must be cited.